**Questions and answers: planned rotation versus a leaked Compliance API key**

*When is a Claude Compliance API key deleted in a planned rotation?*
Last. For a Compliance Access Key or a Console Admin API key, create a new key with the same scopes, switch the integration over, confirm that it succeeds, and delete the old key only after that. This order avoids downtime. A new Console Admin API key created while the Safety Cases API is available also receives the Safety Cases scopes.

*Does that order hold after a leak?*
No. A leaked Compliance Access Key or Admin API key is deleted right away. The follow-up work is to audit the Activity Feed, which is the Compliance API's record of organization events, and to rotate downstream credentials within the key's reach.

*How are the key's Compliance API calls found?*
Query the feed with `activity_types[]=compliance_api_accessed`. Matching on the key is done in your own client: select entries with `actor.type` equal to `api_actor` and an `actor.api_key_id` equal to the compromised key's ID.

*Does that query show what an Admin API key did through the Admin API?*
It does not, because those calls are filed under different activity types. Run the query with no activity type filter and match `actor.type` of `admin_api_key_actor` together with `actor.admin_api_key_id`. Expect that ID to start with a different prefix than the key's `api_key_id`.

*Is an empty audit proof that nobody used the key?*
It is not proof. The feed omits some Compliance API calls even when they succeed, so a key with no `compliance_api_accessed` entries may still have been used.